**Q: We want only a few of our Slack channels to get tokens from the authorization server we connected to Claude Tag. Can we allowlist them, and does the list stay valid?**

Yes, and where your use case allows, that is the recommended setup. Each agent (Claude's identity in one Slack channel) has a full subject: the `sub` claim, made of your **Subject prefix** followed by the agent's ID. Accept only the full subjects of your own agents, and confirm that a subject starts with your **Subject prefix** before you add it.

The list needs upkeep because agent IDs change. Update it when a Slack channel is deleted and recreated. An ID can also change when a channel is shared with another workspace in your Enterprise Grid or stops being shared, and if it does, update the list then too.